**`beta_agent_toolset_20260401(env)`**

`beta_agent_toolset_20260401(env)` is the Python SDK function that returns the standard tool implementations for Claude Managed Agents self-hosted sandboxes, a beta feature. TypeScript names it `betaAgentToolset20260401(ctx)`, and Go names it `agenttoolset.BetaAgentToolset20260401(env)`. Its argument is an `AgentToolContext`, the execution context that defines the working directory and path policy for tool calls. The returned tools are `bash`, `read`, `write`, `edit`, `glob` and `grep`.

```python
tools = beta_agent_toolset_20260401(env)  # env is an AgentToolContext
```